Plain manifests and `kubectl apply` are all that a community radio network uses to deploy software, including the piece that lets Claude browse its program schedule. With the server certificate due for renewal, the developer sees directions for Helm and for Docker Compose, and concludes that neither one fits.

The Helm directions do fit. When a Claude Enterprise MCP tunnel with your own certificates is deployed through Argo CD or `kubectl apply`, including Kustomize, follow the Helm instructions wherever your tool has none of its own.

For this renewal, that means writing the checked `tls.crt` and `tls.key` to the `tunnel-tls` Secret that `serverCertSecret` names, then reading the `mcp-proxy` log for `TLS certificate reloaded`. The Helm commands use the name `mcp-tunnel`, so an install with another name substitutes its own.